Late in long sessions, a grant-finding assistant for nonprofits is carrying dozens of funding listings that were rejected an hour earlier. The conversation still fits, so its developer assumes that nothing needs to be removed until a limit is reached.

Fitting is only part of the picture. Context is a finite resource with diminishing returns, and irrelevant content degrades model focus. Context editing, a beta feature of the Claude API, lets the developer selectively clear specific content from the history as it grows. That gives fine-grained runtime control over what Claude receives, and it also helps with cost and with staying inside limits.

Because the stale listings are tool results, the developer sends the beta header `context-management-2025-06-27` and enables the `clear_tool_uses_20250919` strategy. For most long-running conversations, server-side compaction remains the primary strategy; context editing suits cases like this one, where particular content should go.